Defense counsel for a retailer is tempted to skip an embarrassing email chain when questioning a former store manager and stick to the helpful material. The deposition-prep skill in Anthropic's claude-for-legal litigation-legal plugin covers both, in a set order. Good facts are locked in before any confrontation. Claude draws them from the key favorable facts in the plugin's configuration file, `~/.claude/plugins/config/claude-for-legal/litigation-legal/CLAUDE.md`, that this witness can establish, and from documents supporting the theory that the witness authored or received. Bad facts follow and are confronted with documents. The skill's reasoning is that the witness will be asked about those facts anyway, so counsel should "get your version first" and should know how the witness will explain the documents that hurt. The email chain would go into the outline.